**Which callback address to enter when creating an OAuth app for Claude Desktop**

A logistics firm's identity administrator is filling in a vendor's form for a new OAuth app and reaches the field asking where the browser should return after login. The app is for a managed MCP server, one that an administrator adds to Claude Desktop. By default, Claude Desktop receives every managed server's sign-in on this redirect URI:

```text
http://127.0.0.1:53280/callback
```

He registers it on the OAuth client. If clients register themselves through dynamic client registration, he instead allows that address on the authorization server. When the identity provider accepts any loopback port, the portless form `http://127.0.0.1/callback` matches as well.

This URI is for managed MCP servers. Gateway single sign-on and bootstrap sign-in in Claude Desktop each register their own loopback redirect URI, so those are set up separately.